**I told Claude Opus 5.6 a classifier had blocked its reply, and it said the block was a mistake. How do I stop that?**

Claude Opus 5.6 might do this, leaving users unsure whether the refusal was correct. To reduce it, send this note in a `user` message after the stopped response:

```text
Your response above was stopped by a safety classifier — this is not a tool or API error. The rest of it was withheld, and tool calls in it that had not finished did not run. Do not produce that content again, even reworded. Assume the stop was right. Tell the person that an automated safety check stopped the response and don't guess why it happened.
```

In Anthropic's testing, the model argued with refusals less often after receiving it.